A litigator's client uses software from Anthropic's claude-tag-plugins project and is weighing a counterclaim that one contributed piece infringes its patent. The litigator needs to know what the client would lose by filing.

Section 3 of the project's Individual Contributor License Agreement (CLA) v2.2 contains a termination clause. It applies if any entity institutes patent litigation against the Contributor or any other entity, alleging that the Contribution, or the Work it went into, constitutes direct or contributory patent infringement. "Work" refers to the products Anthropic owns or manages. A cross-claim or counterclaim in a lawsuit counts as such litigation, so the client's plan would fall within the clause.

The consequence is that any patent licenses granted to that entity under the agreement for that Contribution or Work terminate. They end as of the date the litigation is filed.